`RepResult` records one repetition (rep) of an eval example for one variant in the hillclimb state schema (v2), used by the claude-api skill's eval reports.

```ts
{
  rep?:         number,
  status?:      string,
  scores:       { [metric_id]: number },
  explanation?: { [metric_id]: string },
  model?:       string,
  perf?:        { [perf_field_id]: number },
  attachment?:  string,
  transcript?:  Turn[],
}
```

`scores` maps metric ids to numbers and is the one field that is not optional. `rep` counts from 0, and when it is absent the object's array index is used. `transcript` is an array of `Turn` objects.